Working alone on a freelance contract, Mateus has nobody to look over his functions before he ships them. He wants a small script that gives a second opinion.

The Claude API does this in about 20 lines with the Anthropic TypeScript SDK. He puts the code in a string, embeds it in a user message, and sets a reviewer persona in the `system` parameter, which holds the system prompt.

```typescript
import Anthropic from "@anthropic-ai/sdk";

const client = new Anthropic();

const buggyCode = `
function add(a, b) {
  return a - b;
}
`;

const response = await client.messages.create({
  model: "claude-sonnet-5",
  max_tokens: 2048,
  system: "You are a terse senior code reviewer. Give feedback in one paragraph.",
  messages: [
    { role: "user", content: `Review this code:\n${buggyCode}` },
  ],
});

for (const block of response.content) {
  if (block.type === "text") {
    console.log(block.text);
  }
}
```

When this script runs, `claude-sonnet-5` spots that `add` is subtracting and says so in one paragraph.